A tabletop-RPG publisher generates whole campaign books with Claude, so its Rust tool allows 64,000 output tokens per request. Nobody watches the text arrive, and the developer used a plain `client.messages().create(params)` call. That call now returns an error.

The Anthropic Rust SDK, a beta library, returns an error when a reply with a large `max_tokens` value isn't streamed. The fix is to stream the request while ignoring the individual events. `accumulate()` makes the SDK build the message, and `final_message()` returns it once complete, with no event loop needed:

```rust
let question = MessageParam::user("Write the full campaign book for the desert setting.");
let params = MessageCreateParams::builder()
    .model(Model::ClaudeOpus5_6)
    .max_tokens(64_000)
    .messages([question])
    .build();
let stream = client.messages().create_stream(params).accumulate().await?;
let message = stream.final_message().await?;
```

The tool ends up with a single finished message, as it originally wanted.